**Should the old copy of a file be overwritten in history?**

No. When a file your application already passed to Claude is edited, the earlier call and its result stay exactly where they are. Rewriting them would change an earlier message, which on Claude models with preserved thinking, such as Claude Opus 5.6, can make later thinking invalid and lead to a 400 error from the Claude API. Deliver the fresh text by appending a second `tool_use` block with a new `id` and a `tool_result` block that matches it. Repeat this, with another new `id`, for every later version.